Which token rates and rate limits govern a Messages API request that sends only new messages plus the ID of the previous response? Anthropic's answer is the standard Claude token rates, together with the rate limits that already exist. Those terms cover requests that add the `thread` parameter to use the feature called message threads.